**What workspace API keys and Console roles guard**

Deciding who holds a workspace's API keys, and who has the Developer or Admin role in the Claude Console, also decides the limits on data stored for each agent session. Deleting a session is the third limit, and until that happens the data remains on Anthropic's servers. In Claude Managed Agents, which is in beta, this data is the session history.